Suppose one PDF needs two separate analyses from Claude. Encoding happens once, and the resulting base64 string is repeated in the `document` block of each request. What changes between requests is the prompt text and the `custom_id` label. Both requests are then submitted together with the Message Batches API, shown here in Python with `pdf_data` as the already encoded file.

```python
import anthropic

document = {
    "type": "document",
    "source": {"type": "base64", "media_type": "application/pdf", "data": pdf_data},
}

def entry(custom_id, prompt):
    return {
        "custom_id": custom_id,
        "params": {
            "model": "claude-opus-5-6",
            "max_tokens": 1024,
            "messages": [
                {"role": "user", "content": [document, {"type": "text", "text": prompt}]}
            ],
        },
    }

client = anthropic.Anthropic()
message_batch = client.messages.batches.create(
    requests=[
        entry("my-first-request", "What are the key findings in this document?"),
        entry("my-second-request", "Extract 5 key insights from this document."),
    ]
)
```